Early access to something that is not yet part of the standard Claude API, whether an experimental feature or a new model capability, comes through a beta header. Consider a developer setting `allowed_domains` or `blocked_domains` for the `web_search` and `web_fetch` tools of an agent in Claude Managed Agents, where those domain lists have Beta status. The header that Managed Agents uses, and that this developer needs, is `managed-agents-2026-04-01`.